The tool runner (beta) in the Claude API SDKs executes your tool functions automatically whenever Claude requests them. That matters for tools with side effects, such as sending emails, modifying databases or making financial transactions. For these tools, validate the inputs that Claude supplies, and put destructive operations behind a gate that requires human approval before they proceed.